Hiro is building a web service that coaches connect to their own Zoom accounts. He is designing the database and wants to know whether Zoom gives the app anything longer-lived than the token that expires after an hour.

The Zoom plugin for Claude, in Anthropic's knowledge-work-plugins repository, answers this in its OAuth flows guide. User OAuth, the flow for SaaS apps serving other Zoom users, issues a refresh token alongside the 1-hour access token, and the guide says it commonly lasts about 90 days. Device Flow, used for TVs and kiosks, does the same. The word "commonly" is the guide's own, so Hiro should read 90 days as a typical figure.

Server-to-Server (S2S) OAuth and the Chatbot flow issue no refresh token at all. Apps on those flows request a new access token when the current one expires.